**I've got a React app spread over lots of files from the web-artifacts-builder skill. How does that become something I can actually view in a Claude conversation?**

Run the bundling script:

```bash
bash scripts/bundle-artifact.sh
```

It produces `bundle.html`, a self-contained artifact with all JavaScript, CSS and dependencies inlined. That one file can be shared directly in Claude conversations as an artifact. Bundling has one stated requirement: the project must have an `index.html` in its root directory. This is step three of the five in the web-artifacts-builder skill from Anthropic's anthropics/skills repository, and step four is sharing the bundled HTML file in conversation so the user can view it.